**I figured structured outputs was an Opus/Sonnet/Haiku feature. What about Claude's Fable and Mythos models, including the preview one?**

Fable and Mythos models are supported too, and that includes the preview. On the Fable side, structured outputs works with three model IDs: `claude-fable-5-2`, `claude-fable-5-1` and `claude-fable-5`. Mythos has four: `claude-mythos-5-2`, `claude-mythos-5-1`, `claude-mythos-5` and `claude-mythos-preview`.

So each of the 5-2, 5-1 and 5 versions is covered in both families, and Mythos adds `claude-mythos-preview` on top. Structured outputs, which has Claude respond with JSON shaped by a schema you supply, is a stable feature, and these seven models sit on its supported list next to the Opus, Sonnet and Haiku models.